Preparing for a quarterly review, Jerome Zhang wants two things within reach: data on rival companies and the tickets where engineers track customer requests. His company subscribes to Klue and files tickets in Jira, and he uses Anthropic's sales plugin from the knowledge-work-plugins repository.

The plugin treats these as two categories. Competitive intelligence (`~~competitive intelligence`) has one included server, Similarweb, with Crayon and Klue as other options. The project tracker category (`~~project tracker`) includes Atlassian (Jira), with Linear and Asana as other options. The backticked names are the placeholders shared across plugins in the repository.

Jira is therefore included, and Klue is not. Jerome can still use Klue by connecting a server for it, because the plugin is tool-agnostic and any MCP server in a category works.